After updating Claude Code, an engineering manager named Omar noticed that similar Sonnet 5.5 sessions were reporting lower costs than the week before. His tracking spreadsheet still assumed the older rate for cache reads, the tokens read from the prompt cache.

The difference came from Claude Code 2.1.296, released October 9, 2026. That version updated its cost figures to price Sonnet 5.5 cache reads at $0.10 per million tokens, where they had been priced at $0.20. The update applied in four places:

- the `/cost` command
- the status line
- the `--max-budget-usd` flag
- the SDK's cost figures

A session with 10 million Sonnet 5.5 cache-read tokens therefore counted $1 for them instead of $2. Omar should change the rate in his spreadsheet for Sonnet 5.5 only, because the price of a cache read differs by model.